Mei, a freelance data engineer, has a gateway address in her personal settings from an earlier client project. Next to it she saved custom model names and a small window for automatic compaction. Now she works in the desktop app on Anthropic's API, and those choices seem to have no effect.

Claude Code 2.1.332 changed Claude Desktop's Code tab on Anthropic's API to ignore two kinds of values in a user's own settings when they sit beside a gateway address. The first kind is default, side-request, alias and subagent model ids that don't start with `claude`. The second is a `CLAUDE_CODE_AUTO_COMPACT_WINDOW` under 200K.

For the window, Anthropic's changelog says to use the `/autocompact` command instead. For the models, the rule that ignores ids covers only those not starting with `claude`, so Mei checks each id she saved.